**Do I split server-side and client-side constraints into separate attributes?**

*I learned that some constraints in the Claude PHP SDK go to the API and others stay with the SDK. For an age field in structured outputs I want a description and a range. Two attributes, then?*

One is enough. A single `#[Constrained]` attribute accepts arguments of both kinds, and the SDK sorts them out.

```php
#[Constrained(description: 'Age in years', minimum: 0, maximum: 150)]
public int $age;
```

`description` is in the API-enforced group, so "Age in years" is sent in the schema. `minimum` and `maximum` are in the SDK-validated group. They are removed from the sent schema as constraints, appended to that same description, and checked by the SDK against the response. The range of 0 to 150 is therefore validated by the SDK rather than enforced by the Claude API.